A startup founder choosing an AI provider has been comparing models one against another. An adviser suggests asking what kept another company committed to its choice beyond a single release.

Deepgram, which builds speech models, gave its reasons in an Anthropic case study. Kris Efland, Deepgram's VP of Engineering, said: "The differentiator is the ecosystem with Claude Code, Cowork, MCP, skills, and subagents." He added, "That's a depth of integration we haven't reached with any other provider." These are Efland's judgments about his own company's experience.

Several items on his list had clear roles at Deepgram. Claude Code ran the default engineering loop. MCP, the Model Context Protocol, connected it to systems such as GitHub and Grafana. Skills were reusable solutions shared as SKILL.md files. In the Deephive support system, a central Opus-class agent spawned parallel, read-only Sonnet-class workers to gather context.